**Why a logged-in browser session should not run Claude's scripts**

Script executed inside a webpage can do everything that page can, from using its cookies and storage to making same-origin requests. A session holding credentials is therefore the wrong place to let Claude execute JavaScript. In a credential-free session, the remaining precautions are to record the code Claude produces, to leave the domain allowlist active, and to handle whatever value comes back as untrusted. These conditions govern `javascript_exec`, the optional scripting member of `browser_toolset_20260801`, the Claude API's browser use tool.